An organization wants a Claude Platform workspace to move from a key in AWS KMS to one in Azure Key Vault. The existing workspace cannot make that change. The organization instead sets up a fresh workspace that uses the Azure Key Vault key and shifts its traffic there. The same path applies to any change of key, because the attachment of a customer-managed key (CMEK), the customer-held key that encrypts the workspace's data, is permanent.